**Worked example: a status page kept fresh by a routine**

This example follows a developer using Claude Code 2.1.275, released September 17, 2026, to publish an artifact (a page created with the Artifact tool) and keep it updated with a routine.

*Publishing.* She asks Claude to publish a build-status page. On a first publish, this version of the Artifact tool asked for a one-word tab icon, which replaced the earlier emoji favicon. The publish result then told her who could open the page and what the owner's Share menu offered; read results gained the same information.

*Redirecting mid-turn.* While Claude is still working, she types two corrections, and they queue. Not wanting to wait, she presses ctrl+enter. This send-now key, also available as ctrl+x ctrl+s, was new in 2.1.275: it interrupted the current turn and sent both queued messages together. The messages stayed gray until the model received them.

*Automating.* She has a routine that refreshes the numbers. The page is not public and she can edit it, so under the release's change, scheduled runs and Run now runs saved data to the artifact and republished its page without asking. Had the artifact been public, the run would still have asked, and the same held for a first publish or a delete.

*Collaborating.* A teammate who was given edit access asks Claude to fix a heading. The release improved the Artifact tool's guidance for this case, directing Claude to update the shared artifact in place rather than publish a separate copy.